**Hi all, we used to slip reminders like "the user is on the mobile app" into a trailing assistant message, plus a nudge so harmless requests weren't declined. Where do those go on Claude Sonnet 5.6?**

Both move to the user side, because Claude Sonnet 5.6 rejects prefill (a final assistant message that you write) with a 400 error. Context reminders belong in the user turn. For unwanted refusals, clear instructions in the user message are usually enough.

If you also prefilled to continue an interrupted reply, that becomes a user message too, for example:

```text
Your previous response was interrupted and ended with `[previous_response]`. Continue from where you left off.
```